**Briefing: RSVPify, the Company and Its Claude Connector**

**The company.** RSVPify has its headquarters in Chicago, Illinois, and its website is rsvpify.com. It says that over half of the Fortune 500 trust it.

**How RSVPify positions its product.** The company calls RSVPify an event operations platform for organizers who need simplicity, speed and powerful automation across the whole event lifecycle. By its account, the platform covers online invitations, registration, ticketing and check-in, at scales from intimate gatherings up to large-scale enterprise programs. RSVPify also claims enterprise-grade security, robust branding controls and bidirectional integrations.

**What the connector adds.** RSVPify offers a connector for Claude, through which a user works in RSVPify while staying in the conversation. With it, users can build event websites and create registration forms, manage and seat guests, send campaigns and generate reports.

**Reporting in practice.** One use given in RSVPify's Claude marketplace listing is generating a custom report or an event wrap-up. The example prompt asks Claude for a wrap-up of an event called the Leadership Summit and lists four things to include:

1. attendance
2. top registration questions
3. dietary requirements
4. revenue

The exact wording is "Give me a wrap-up for the Leadership Summit – attendance, top registration questions, dietary requirements, and revenue".